A plant biologist named Chen has a file of treated and control measurements and wants a statistical comparison with a figure.

Claude Science, Claude's set of research plugins and interactive viewers, runs this in a chat once the **Claude Science: Research and analysis** set is added. Chen starts a new chat and attaches the file. He then selects **Science** in the message box's **+** menu, or names Claude Science in his message:

```text
Use Claude Science to test whether the treated and control groups in this
file differ. Tell me which test you'd use and why before you run it, then
make a figure.
```

When his data spans a whole folder, he opens the Claude desktop app, selects **+** in the message box, and selects **Add folder**.